**Q: We keep an `availableModels` allowlist for Claude Code. Two questions: how do we make sure the Default option in `/model` respects it, and what can we do about the main model being overloaded?**

Each question has its own setting. `enforceAvailableModels` keeps the `/model` Default choice inside your `availableModels` allowlist. `fallbackModel` names backup models for Claude Code to use when the primary model is overloaded.

Neither key is limited to administrators. Both have the scope `Any file`, so they can go in the user file `~/.claude/settings.json`, the project file `.claude/settings.json`, the local file `.claude/settings.local.json`, or the managed settings that your organization deploys.